**Fiscal.ai: timing and verification of fundamentals**

Fiscal.ai, a connector on the Claude marketplace, makes two claims in its listing about the fundamental metrics and ratios that it supplies. The first concerns timing: Fiscal.ai says it delivers them minutes after earnings are reported. The second concerns checking the numbers: every figure, according to the listing, is verifiable through direct links to the source filing, meaning the filing from which that figure was drawn.